**Why did we get a failure email about a bucket nobody uses anymore?**

*We switched our last workspace off it, then removed Anthropic's access as cleanup. The Console just says Draining.*

Removing the access was premature. In Enterprise Frontier Safeguards (EFS, beta), a customer-owned bucket is **Draining** when no workspace uses it now but at least one did before. For Amazon S3, the Admin API `status.type` is `draining`. In that state you need to keep both the bucket and Anthropic's access to it.

Anthropic continues to check **Draining** buckets once a day. A failed check doesn't change the label, which stays **Draining**, but Anthropic usually still sends an email about the failure. That likely explains both your message and the unchanged status.